`name` is the required body parameter of the Claude API's Create Service Account endpoint (`POST /v1/organizations/service_accounts`). It is a string that identifies the new service account, a non-human workload identity, as a slug: lowercase letters, digits and hyphens, with a length of 1 to 255 characters. No two service accounts in an organization can share a name, and submitting a duplicate returns HTTP 409. A valid body looks like this:

```json
{"name": "ci-deploy-bot"}
```